Every quarter, a freight brokerage's pipeline swaps the key that Claude uses from Slack to query shipment tracking. The job pushes the fresh key without looking at where it will be sent, although several admins can edit that setup.

The job should read first. In the Claude Tag API (beta, Claude Enterprise only), the key is a credential in a Claude Tag Bundle, which stores secrets for outside services. The credential's hosts and settings, including any token endpoint, apply to the new secret, and another person might have altered them. With the Python SDK, the job fetches the credential before rotating:

```python
import anthropic

client = anthropic.Anthropic()

credential = client.beta.organization.claude_tag.bundles.credentials.retrieve(
    "apc_01SvpyRQK3nN6eH9uhRA7n1q",
    bundle_id="capp_011CZkZjLP1cWxj5EtMmdgbq",
)
```

It then compares the hosts and settings with the expected values and sends the new secret only once they check out.